Writes in the anthropics/commerce-agents reference agents are gated on provenance, meaning that an id must be on the session's record before a write accepts it. On the merchant side (`merchant_agent/gates.py`), staging is limited to ids in `seen_listings` and `read_listings`, and apply and discard are limited to ids in `seen_changes`. For shoppers, catalog and order reads in the session supply the ids allowed in a cart write, with one exception: a line already in the cart can be updated or removed. `check_provenance` and `remember_order_items` in `shopping_agent/gates.py` handle this through `ShoppingSessionState.seen_products`.